FDA-Clinical-Protocol-Template.md is an asset of the clinical-trial-protocol skill in Anthropic's anthropics/healthcare GitHub repository. It is a suggested protocol format for Phase 2 and 3 clinical trials funded by the National Institutes of Health (NIH) and conducted under an FDA Investigational New Drug (IND) or Investigational Device Exemption (IDE) application. Among its regulatory, ethical and oversight parts, Section 10.1.4 is titled "Future Use of Stored Specimens and Data", Section 10.1.5 is "Key Roles and Study Governance", and Section 10.1.6 is "Safety Oversight".